**A metric that can no longer tell variants apart**

Once a variant of a Claude app beats the saved baseline outputs in nearly 100% of pairwise judgments, the win rate stops discriminating and further improvements barely register. Swapping out the old baseline is the wrong response. Keep it, freeze the saturating variant's outputs as well, and report a win-rate column against each set in later rounds. The newly frozen set is called the second reference.